The case for re-running failures at higher effort on Claude Platform rests on cost, not accuracy. The policy tries each task at a low effort level and repeats only the failed ones at a higher level. With Claude Opus 5.5 on a SWE-bench Pro subset, it edged past a fixed `high` setting in pass rate, but most of that small gain comes from having a second attempt at all. Taking the failures of a single `high` run and repeating them at `high` scores about the same, only at greater expense.